Say the job that polls Security posture activities from Anthropic's Compliance API Activity Feed is down for six hours. Its 4-hour look-back window no longer spans the whole outage. A shorter problem is simpler: if one request fails even after the Compliance API error-handling retries, end the run and let the next one read its whole window again. For failures or stops beyond 4 hours, the missed activities are read by the next daily 15-day re-read.